**Running the Claude apps gateway in a pod with no public DNS**

When a pod has no route out except the forward proxy and can't look up public DNS names, or when the proxy won't accept `CONNECT` to an IP address, the Claude apps gateway can leave name resolution to the proxy. There is a cost: the gateway's SSRF guard, its own check on destination addresses, is lost for proxied requests if the proxy connects to whatever is requested. The proxy's allowlist therefore has to match or exceed that check in strictness before you switch on this mode, which is called proxy-only egress and needs v2.1.277 or later.